**Forum thread: "Can I reuse a root we already have for a Claude Enterprise MCP tunnel?"**

*Question.* We're bringing our own certificates to an MCP tunnel in Claude Enterprise and plan to use the **Your own CA** option. We have an internal self-signed root that signs certificates for many internal services. We could also point at the public root behind our website's certificate. Will either one work?

*Answer.* Neither fits.

The public root is out because Anthropic refuses a publicly trusted root as a tunnel's certificate authority (CA). The required type is a private, self-signed root. An intermediate CA isn't that type either, even though it uploads without an error.

Your internal root is the right type, since it is private and self-signed, but it fails the use requirement: the CA has to be dedicated to the tunnel. A root that also signs for other services is not.

That leaves creating a new root for this tunnel alone. For a new CA, use an ECDSA key on P-384. Under **Your own CA**, ECDSA is the only key type allowed, and the key must not be protected by a passphrase.

Make sure that the new certificate carries these three extensions:

- `BasicConstraints` set to `CA:TRUE` and marked critical
- `KeyUsage` that includes `keyCertSign`
- `SubjectKeyIdentifier`

*Follow-up.* Our template sets `CA:TRUE` but leaves the extension non-critical. Is that close enough?

*Answer.* No. The critical marking is part of the requirement, so change the template before you generate the certificate. `KeyUsage` only has to include `keyCertSign`, and `SubjectKeyIdentifier` only has to be present.